**Retired buckets and keys under Enterprise Frontier Safeguards**

Enterprise Frontier Safeguards (EFS), a beta feature that Google Cloud labels Preview, stores retained Claude prompts and responses in a Cloud Storage bucket that the platform provides, along with an encryption key. On Claude Models on Google Cloud (Google managed), swapping in a new bucket or key does not release the previous one. The platform has to leave the replaced resource functioning until it expires, since Anthropic continues to need it for data that was stored before the swap.